**Could someone show me a complete MCP message for watching one config file and also learning when the server's tools change? I keep guessing at the shape.**

Under the Model Context Protocol (MCP) 2026-07-28 specification, a single `subscriptions/listen` request from the client covers both:

```json
{
  "jsonrpc": "2.0",
  "id": "listen-1",
  "method": "subscriptions/listen",
  "params": {
    "_meta": {
      "io.modelcontextprotocol/protocolVersion": "2026-07-28",
      "io.modelcontextprotocol/clientInfo": {
        "name": "ExampleClient",
        "version": "1.0.0"
      },
      "io.modelcontextprotocol/clientCapabilities": {}
    },
    "notifications": {
      "toolsListChanged": true,
      "resourceSubscriptions": ["file:///project/config.json"]
    }
  }
}
```

Inside `notifications`, `toolsListChanged` opts in to tool list changes, and `resourceSubscriptions` is an array naming the resource to watch, here `file:///project/config.json`. The `_meta` object carries the protocol version, client info and client capabilities. The request opens a long-lived channel, and the server MUST NOT send notification types the client did not explicitly request.